Nadia builds an internal dashboard in Ruby that follows her company's Claude Managed Agents. She wants output to appear piece by piece, lists to read in reverse order, and her server to be told when an agent or a deployment changes. She currently polls and re-sorts everything herself.

Version 1.53.0 of the Anthropic Ruby SDK (2026-06-30) covers those needs. It added Managed Agents event delta streaming, reverse pagination, and agent and deployment webhook events. It also added agent overrides and vault credential injection scoping.

A second batch came in version 1.57.0 (2026-07-22), which added Managed Agents model effort, initial session events, and threads delta streaming. The two streaming additions are separate: event deltas date from 1.53.0 and thread deltas from 1.57.0. For both, Nadia needs 1.57.0 or later.